# Questions and answers: user profiles, workspaces and members in the Anthropic PHP SDK

**When did User Profiles become generally available in the Anthropic PHP SDK?**
In version 0.60.0, released on 2026-10-20.

**How can a PHP app follow enforcement on a user profile?**
Two releases cover it. Version 0.61.0 (2026-10-20) added organization webhook endpoints and user profile enforcement events. Version 1.1.0 (2026-10-21) added enforcement status, enforcement actions and a filter to user profiles.

**Which webhook event reports a change in a profile's program status?**
The event is `user_profile.program_status_updated`. Version 1.7.0 (2026-11-09) added it, and made organization webhook endpoints accept it.

**What controls exist for listing workspaces?**
The `include_default` parameter came with 0.55.0 (2026-10-06). The `ids` filter came a month later, with 1.5.0 (2026-11-04).

**Can a workspace's rate limits be changed from PHP?**
Yes. Workspace rate-limit updates joined the Admin API support in 0.60.0 (2026-10-20), the same release that made User Profiles generally available.

**Is there a way to sign organization members out of every place they are signed in?**
Version 1.6.0 (2026-11-05) added support for signing organization members out everywhere.

**Which release covers telemetry destinations?**
Version 0.58.0 (2026-10-14) added them to the Admin API, along with a telemetry destination test endpoint.

**What single version includes everything above?**
Version 1.7.0, because the `user_profile.program_status_updated` event is the latest addition in this list.